An engineer building a Windows app for virtual property tours is wiring up a record button. She asks whether the button handler must verify that recording is possible, or whether the starter code she copied already does so.

Her code comes from the `RecordingManager` class in the Zoom plugin's cloud recording example for the Zoom Video SDK, in Anthropic's knowledge-work-plugins repository. There, `StartRecording()` performs the check itself. It first calls `CanStartRecording()`, which fetches the recording helper with `getRecordingHelper()` and checks `canStartRecording()`. Only when that check succeeds does it call `startCloudRecording()`:

```cpp
if (!CanStartRecording()) {
    return false;
}

ZoomVideoSDKErrors err = m_recordingHelper->startCloudRecording();
```

Because `CanStartRecording()` stores the helper in `m_recordingHelper` and returns false when it is null, the start call never runs without a helper. Her button can call `StartRecording()` and treat a false result as a recording that did not start.